**Worked example: four questions from a new engineer about Claude Opus 4.8**

An engineer inherits a service that calls Claude Opus 4.8, a legacy Opus model, on the Claude API. She writes down four questions and answers each from a different Anthropic reference.

**1. What does a monthly job of 10 million input tokens and 2 million output tokens cost?** At $5 per million input tokens and $25 per million output tokens, the job costs 10 × $5 + 2 × $25 = $100. The Batch API discounts input and output by 50%, which brings the same job to $50. For anything beyond this estimate she opens https://platform.claude.com/docs/en/about-claude/pricing, the Pricing page, which carries the whole price list along with batch discounts and prompt caching rates. Cache read prices differ by model; on Claude Opus 4.8 a cache read is $0.50 per million tokens.

**2. What kind of identifier is `claude-opus-4-8`?** The workings of model IDs, aliases and pinned snapshots are the subject of "Model IDs and versioning" at https://platform.claude.com/docs/en/about-claude/models/model-ids-and-versions, so she reads that page before touching the string.

**3. Which instructions does Claude Opus 4.8 receive when a colleague chats with it on claude.ai?** The text is public. The system prompts release notes in the Claude Platform documentation include the system prompt that Claude Opus 4.8 uses on claude.ai and in the Claude apps, at https://platform.claude.com/docs/en/release-notes/system-prompts/overview#claude-opus-4-8.

**4. How was the model assessed for safety?** This question belongs to the system card, a separate document from the system prompt despite the similar name. The card at https://www.anthropic.com/claude-opus-4-8-system-card covers the safety evaluations of Claude Opus 4.8 and the deployment decisions made for it.